Previously approved, new to Anthropic, or holding an organization but no approval: customers referred by a Claude Platform vendor for zero data retention (ZDR) proceed differently. Those Anthropic approved earlier link their user profile and skip a new application. Those lacking an Anthropic organization create one. Applying is limited to an admin of the customer's organization. The vendor prepares them with the guide "Apply from a vendor's link" and, when they're ready, creates for their user profile the thing they start from: the enrollment link.